The finding format of the `incident-investigate` skill in Anthropic's claude-tag-oncall plugin expresses certainty in words. It has five terms: confirmed, probable, possible, unlikely and ruled out. Claude applies them only to the cause of an incident. Severity is handled separately, as a guess in the org's own terms with no confidence scale or percentage attached.